A technical writer helping Anthropic's DevRel team has drafted the introduction page for a reusable skill in her own layout. She asks whether that layout is acceptable and whether anything else must succeed before the skill is submitted to anthropics/claude-code-playground, the team's GitHub collection of Claude Code setups, skills and demos. The repository's pull request template settles both questions in one line of its Pre-flight section, the checklist that a contributor ticks when proposing an entry: "Entry README follows `_template/README.md` and the pre-flight scan passes". Her draft therefore has to be reworked to follow `_template/README.md`, and the pre-flight scan has to pass. Because the two conditions share one checkbox, meeting only one of them isn't enough to tick it. The full checklist is kept in `_template/PREFLIGHT.md`.